`onLiveTranscriptionMsgError` is called when a translation error occurs in the Zoom plugin's Windows Meeting SDK captions example. It receives two `ILiveTranscriptionLanguage*` arguments, `spokenLanguage` and `transcriptLanguage` (the target), prints "Transcription error occurred", and logs each non-null language with `GetLanguageName()` through `std::wcout`. The handler `onSpokenLanguageChanged` uses that same method to log a newly selected spoken language.

```cpp
if (spokenLanguage) {
    std::wcout << L"  Spoken: " << spokenLanguage->GetLanguageName() << std::endl;
}
if (transcriptLanguage) {
    std::wcout << L"  Target: " << transcriptLanguage->GetLanguageName() << std::endl;
}
```